**Streaming and file downloads: versioned too?**

*I get that ordinary message calls have an API version. I figured streaming and binary downloads in the C# SDK were outside that system. Right?*

No, they're inside it. Every request to the Claude API uses an API version, whatever the method. With the Anthropic C# SDK, that version is the one that was current when your installed SDK's major version was released. All three of these calls follow that rule:

```csharp
var message = await client.Messages.Create(parameters);
var stream = await client.WithRawResponse.Messages.CreateStreaming(parameters);
var file = await client.Files.Download(new FileDownloadParams { FileID = "file_id" });
```

To work out which version applies, check the major version of your `Anthropic` package. Release 13.0.0 is the first to use `2026-10-21`.